# Questions and answers: the end of client-side Auto mode checks

These answers concern Claude Desktop on 3P deployed with Amazon Bedrock. Auto mode is the mode in which a safety check reviews Claude's actions and blocks risky ones.

**An announcement mentions "client-side checks" and "server-side checks." What are they?**
"Client-side checks" is the built-in safety check in Claude Code, which runs Claude Desktop's sessions and reviews actions when the model provider doesn't. "Server-side checks" is the review done by the provider.

**Which one is ending, and when?**
The built-in one. It ends at 10 AM Pacific Time (18:00 UTC) on February 16, 2027.

**Is any organization exempt?**
No. The date holds for all organizations.

**Can users stay on their current app version?**
Only if it is 19.9903.1 or later. After the cutoff, turns in Auto mode can fail on earlier versions, so update Claude Desktop on every device beforehand.

**What about SSH hosts?**
If you install Claude Code on SSH hosts yourself, update those hosts before you update the devices.

**We set `CLAUDE_CODE_AUTO_MODE_SERVER` to `0`. Does that still prevent the provider review?**
Not after the built-in check ends. From then on, sessions ask the provider for the review even when the variable is `0`. If you depend on the variable to keep Code sessions from sending session details to the provider, turn off **Allow Auto mode** (`autoModeEnabled`) before February 16, 2027.